# Troubleshooting wrapped MCP tools in Managed Agents self-hosted sandboxes

These entries apply to Claude Managed Agents (beta) when your self-hosted worker is the MCP client and the MCP server's tools are declared on the agent as custom tools.

### Python can't import `streamable_http_client`

The import in question is:

```python
from mcp.client.streamable_http import streamable_http_client
```

Look at the installed `mcp` version. The function was called `streamablehttp_client` until release 1.24 gave it its current name. Upgrade with `pip install "anthropic[mcp]" "mcp>=1.24"`.

### Some of the server's tools are missing or go unanswered

Find out whether the server paginates its tool list. If it does, the agent needs declarations from every page, and the worker has to list those same pages. The worker answers only tools registered with it. A call to a declared tool that no worker or client serves leaves the session paused with a `requires_action` stop reason until something posts the result.

### Wrapped tools run without asking for approval

The `always_ask` default belongs to the MCP toolset. Wrapped tools are custom tools, and custom tools default to `always_allow`. Add a `permission_policy` to each one. The field is `permissionPolicy` in Java and PHP, and `PermissionPolicy` in C# and Go.

### Startup checks for the Python worker

Confirm that `ANTHROPIC_ENVIRONMENT_KEY` and `ANTHROPIC_ENVIRONMENT_ID` are set, that the client is built as `AsyncAnthropic(auth_token=environment_key)`, and that `/workspace` exists beforehand. After the MCP session is initialized, the wiring should look like this, with `async_mcp_tool` imported from `anthropic.lib.tools.mcp`:

```python
listed = await mcp_session.list_tools()
mcp_tools = [async_mcp_tool(tool, mcp_session) for tool in listed.tools]
await EnvironmentWorker(
    client,
    environment_id=environment_id,
    environment_key=environment_key,
    workdir="/workspace",
    tools=lambda env: [*beta_agent_toolset_20260401(env), *mcp_tools],
).run()
```